Rerunning `terraform apply` straight after a failed create can fail or leave you with a duplicate, because the first attempt may have made an object that Terraform state lacks. With the Anthropic Terraform provider, look for the object before applying again. When you find it, bring it into state with an `import` block that gives the resource address and the object's ID:

```hcl
import {
  to = anthropic_workspace.research
  id = "wrkspc_01AbCdEf23GhIj"
}
```

The import ID for each resource appears on its Terraform Registry reference page.